A fitness studio's contractor is automating three kinds of online event: a one-off nutrition talk, a weekly class held on a set schedule, and an occasional Q&A that repeats whenever the coach is free. The request that creates each event asks for a number describing which kind it is, and he does not know which number fits which.

That number is the `type` field in the Zoom create-webinar body. The REST API webinars reference in the Zoom plugin of Anthropic's knowledge-work-plugins repository lists three values. Type 5 is a single webinar. Type 6 is a recurring webinar with no fixed time, meaning it has no schedule. Type 9 is a recurring webinar with a fixed time, meaning it follows a schedule. For his events, the nutrition talk gets 5, the weekly class gets 9, and the unscheduled Q&A gets 6.